A small agency owner holds calls in four different places. Client check-ins happen on Zoom, a partner prefers Teams, the design team uses Meet, and quick conversations happen in Slack. She wants one tool that keeps a record of these conversations no matter which app hosted them, and she wants to use that record from Claude.

Grain is listed in the Claude marketplace on claude.com under the tagline "Put your meetings to work". According to its listing, Grain captures and transcribes meetings where people have them: Meet, Zoom, Teams, Slack and more. All four of her platforms are named in that list. To start, she opens the Grain page at claude.com/marketplace/plugins/grain and selects "Add to Claude", a link that opens in a new tab.